# Code review: an output style shipped in a Claude Code plugin

Claude Code plugins can include output styles, which are Markdown files that set Claude's role, tone, and format for a session, in an `output-styles/` directory. This pull request adds one for developers who write code with Claude:

```markdown
---
name: Terse reviewer
keep_coding_instructions: true
force-for-plugin: true
---

Keep answers short and point to file names when discussing code.
```

**Line 3, blocking.** Frontmatter field names are lowercase words joined by hyphens, so this should read `keep-coding-instructions`. Claude Code will not warn you, because a misspelled field is ignored with no error. The value then stays at its default of `false`, and a custom style with that default omits Claude Code's built-in software engineering instructions. Our users are coding, so we want that section kept. Note that only the full system prompt contains the section.

**Line 4, please confirm.** With `force-for-plugin: true`, anyone who enables the plugin gets this style automatically, and their own `outputStyle` setting is overridden. There is also no certainty that ours wins: if another enabled plugin sets the same field, Claude Code picks whichever loaded first. The field works only for plugin styles and defaults to `false`, so delete the line if the style should be opt-in.

**Missing `description`, not blocking.** Every field between the `---` markers is optional, so the file is valid without one.

**Testing note.** Seeing the style load does not prove that the frontmatter is sound. A file whose YAML cannot be parsed still loads, under its file name and with no fields set. Run `claude --debug` to surface any parse error before merging.